Midway through a key swap, Rafael is asked by a teammate whether the US region already uses the new encryption key for Claude on Google Cloud's Agent Platform. He has been assuming that the configured key is the one in use.

That assumption can be wrong. In the Claude API's beta Google-managed project data controls, each region's entry in `cmek.status` includes `effective_external_key_id`, the ID (`ekey_...`) of the External Key that the region applies now. While a replacement key is `pending` or `failed`, this field shows the previous key. It is `null` when the region applies no key.

Rafael fetches the settings:

```http
GET /v1/organizations/providers/google/projects/123456789012/data_controls
anthropic-beta: google-managed-data-controls-2026-09-01
```

He then compares the `us` value in `cmek.external_key_ids`, the configured key, with `effective_external_key_id` in the `us` status.